# Worked example: a task and a rubric for an EV charging brief with Outcomes

This example follows the Claude Cookbook Outcomes guide (May 3, 2026) for the Claude Managed Agents beta. A writer agent drafts a one-page brief on EV fast-charging economics, and a grader agent checks it.

The `user.define_outcome` event carries two texts for two readers. The description of the deliverable goes to the writer, and the rubric goes to the grader.

**Preparing the writer.** Its system prompt limits the brief to six sources at most and requires a short verbatim quote for each. Every citation then yields three tests the grader can run: fetch the URL, search the page for the quoted string, and decide whether the quote supports the claim.

**Sharpening each topic.** The rubric must be more specific than the task. Two topics show how:

- The task says "named-operator economics." The rubric asks for GAAP net loss from a 10-K or 10-Q, with the citation pointing to the filing on sec.gov.
- The task says "demand charges." The rubric asks the grader to confirm that the brief states a $/kW figure or a % of operating cost.

Had the second criterion read "check that the brief covers demand charges," most first drafts would pass and the revision loop would never start. Approving everything is the way a grader fails by default, and the rubric is your only means of steering it.

**Result.** In the guide's run, the grader caught a press-release exhibit cited where a 10-K was required, and the writer went and found the right document.